**Panes opened without the user asking**

A pane that a Claude Code mod opens without the user asking depends on the terminal's width. It's placed from 144 terminal columns. After the user has opened that pane once, the threshold drops to 110 columns. A mod is a plugin with a hooks module, and these widths concern only the panes it opens on its own initiative.